**What to put in the vault for a hosted MCP server**

Before saving a secret for a vendor-hosted MCP (Model Context Protocol) server in a Claude Managed Agents vault, check which system issued it. A key meant for the vendor's own REST API usually will not do, because REST access and MCP access are authenticated separately. What servers like `mcp.notion.com` or `mcp.linear.app` typically expect is an OAuth bearer token.